**How Claude Code names what a key does**

Sending a message in Claude Code is the action `chat:submit`, and showing the task list is `app:toggleTodos`. Both names have two parts joined by a colon, a pattern written as `namespace:action`. When customizing shortcuts in the keybindings file, check which actions belong to the context being edited, because every context (such as `Chat` or `Global`) offers a specific list of actions.